At a logistics firm, Tomasz keeps code comments above each function that Claude can call: "only looks things up", "talks to outside services". No client program can read those comments, and he wants the information attached to the tools themselves.

In the Python Agent SDK, the `ToolAnnotations` class carries behavioral hints about a tool. He passes it as the `annotations` argument of the `tool()` decorator. Every field is optional, so he sets only the ones he needs.

```python
from claude_agent_sdk import tool, ToolAnnotations


@tool(
    "track_parcel",
    "Look up a parcel's status",
    {"parcel_id": str},
    annotations=ToolAnnotations(readOnlyHint=True),
)
async def track_parcel(args):
    return {"content": [{"type": "text", "text": f"Status of {args['parcel_id']}"}]}
```

Here `readOnlyHint=True` states that the tool does not modify its environment. These values are hints, and clients shouldn't rely on them for security decisions.